Two similar-looking GUIDs tripped up the builder of a car-rental damage-report drafter on Azure App Service. Asked whom the token is "for", they pasted the managed identity's client ID, and the Claude API login now fails. In Workload Identity Federation (WIF), a federation rule decides which tokens may be exchanged, and its `audience` has to be identical to the Microsoft Entra token's `aud` claim. For v2.0 Entra tokens, `aud` holds the client ID of the app registration created in the tenant to represent the Claude API audience, written `<APP_ID>` below. The safest source for the value is the decoded token itself. The corrected `match` block of the rule:

```json
"match": {
  "audience": "<APP_ID>",
  "claims": {
    "oid": "9f8e7d6c-1a2b-3c4d-5e6f-...",
    "tid": "<TENANT_ID>"
  }
}
```

The managed identity belongs under `oid`, identified by its object ID.